**Q: There's an `auto_raise` key in the spend summary of a spend limit increase request. Is it a true/false flag?**

It is an object in Anthropic's example response for the Claude API's beta Get Spend Limit Increase Request endpoint, nested under `spend_summary`:

```json
{
  "auto_raise": {
    "expires_at": "2019-12-27T18:11:19.117Z",
    "reverts_to": {
      "amount": "50000",
      "type": "amount"
    },
    "spend_limit_increase_request_id": "spend_limit_increase_request_id"
  }
}
```

Three fields appear in it. `expires_at` is a timestamp string. `reverts_to` is itself an object, here with `type` set to `"amount"` and an `amount` given as the string `"50000"`. The third is `spend_limit_increase_request_id`, shown with a placeholder value.